# Questions and answers: reference images in QuickDesign multi-segment videos

These answers follow the narrative-arc reference of the QuickDesign skill, found in the anthropics/claude-plugins-community GitHub repository.

**What is the reference image responsible for?**
It locks identity, wardrobe, location aesthetic and lighting feel. It is one of three connected layers: `--reference-audio` holds voice character steady across segments, and the narrative arc, a 3-beat storyline planned in advance, makes the cuts meaningful.

**Can one image serve an entire video?**
Yes, for pure talking-head segments, where the model speaks or voices over and neither props nor pose change much between segments. A UGC promo of that kind is the typical case. The source reference is reused and no image edits are paid for.

**Who decides when a change is ambiguous?**
The user does. If a subject takes off sunglasses partway through a shot while the reference shows them on, the skill tells Claude to raise the matter in the plan summary before any credit is spent. The choice is between a new reference image at about 24 credits and trusting the action line, with the risk that the reference wins.

**Which reference is wrong for the closing segment?**
A "still life" is wrong, meaning an image of the subject already in the final pose, such as lying down or with hands at the sides. The skill reports that Seedance (the QuickDesign CLI lists Seedance 2.0) has nowhere to go from there and produces 11 seconds of frozen, dead-looking video.

**What should the closer use instead?**
It needs a reference showing the subject mid-gesture, for instance mid-stride or reaching toward an object, made with nano-banana-2 if needed. Its action lines need concrete motion verbs, such as lowering a hand, stepping back and giving a shrug-smile, so that the segment ends on a small movement. A quiet look with a steady camera freezes.